The text `API key has been deactivated.` covers two different states of a key sent to the Claude Compliance API: disabled and deleted. Both yield the same 401 response with type `authentication_error`, so the message alone does not reveal which state applies. The remedy depends on it. A key that was only disabled can be re-enabled and the request resent. A deleted key has no restore path, and the integration needs a newly created key.